**Background work leaves the other tools free**

Starting a long job does not freeze the conversation in a Messages API loop built on Claude's async tools. In Anthropic's Python example, a request to test a package gets its reply as soon as the tests begin, and that reply says they are still running. A later request for the repository's packages gets its complete answer, "api, web", without waiting for those tests. The first kind of reply is a running result, given to `run_tests`. The second is a final result, given to `list_packages`.